On Claude Platform, "compaction at a token threshold" (threshold compaction for short) names a beta feature that writes conversation summaries automatically. The developer attaches a token threshold to an ordinary Messages API request. Once the input tokens reach that number, the API summarizes the older context partway through the same request and carries on from the summary. It is the automatic kind of compaction, so the moment of summarization is determined by the token count rather than chosen by the developer turn by turn.